`Access restricted by network policy. Contact IT Administrator.` is a 403 message from the Claude API to code in a `limited` Claude Managed Agents sandbox (beta, header `managed-agents-2026-04-01`). It covers the restricted calls that fail with 403 and have no vault-specific or memory-specific message. Since the Claude API produces it, extending `allowed_hosts` does not help, and the call must be moved out of the sandbox.